Claude Sonnet 5.6 takes on the changes that Claude Opus 5.6 introduced on Claude Platform, such as `schema_enforcement_failed` stops and the history-editing check for every account, with a single exception. Data retention isn't required for Sonnet 5.6. Opus 5.6, in contrast, requires 30-day data retention unless Anthropic has authorized the organization to use that model with zero data retention.